**Troubleshooting: thinking goes missing in a Claude tool loop**

This entry covers Claude API requests that use extended thinking, the setting that reserves a fixed reasoning budget through `budget_tokens`. A tool loop is the cycle in which the model calls a tool, your code returns the result, and the model continues the same assistant turn.

*Symptom: thinking appears at the start of the turn but never after a tool result.*

Under extended thinking this is the default: one round of thinking, at the beginning of the turn. Add the `interleaved-thinking-2025-05-14` beta to the request, which fixes it on models where interleaving works. Claude Opus 4.6 ignores this beta, so on that model switch to adaptive thinking.

*Symptom: the response contains no thinking block, and the request succeeded.*

Look at the assistant turn in progress that you sent. If its first block isn't a thinking block, the API quietly serves the request with thinking off. There are two causes. Your code may have removed the block during the tool loop, or the request may end with a prefill, meaning assistant text that you wrote for the model to continue. Return the assistant turn complete, with its thinking block first.

*Symptom: the request fails before the loop begins.*

```text
Thinking may not be enabled when tool_choice forces tool use.
```

This 400 `invalid_request_error` appears when `tool_choice` is `any` or names a specific tool, since extended thinking doesn't combine with forced tool use. Change `tool_choice` to `auto` or `none`.